**Q: Claude gave me a batch of custom tool calls, I ran them in order, and the first failed. I skipped the rest. Can I leave them out of my reply?**

Don't leave them out. The Claude API expects a `tool_result` for every `tool_use` block, including calls your application decided not to run. For each skipped call, set `is_error: true` and give a short reason in `content`:

```json
{
  "type": "tool_result",
  "tool_use_id": "toolu_02",
  "is_error": true,
  "content": "Not executed: the preceding write_file call failed."
}
```

Here `tool_use_id` identifies the call that never ran, and the text tells Claude why. Send this block in the same user message as the other results from that turn. The computer use and browser use tools differ on wording: each defines the exact text for skipped calls.